Referring to a Skill in a conversation, guessing its purpose from its name, and finding it among many others all get easier when a set of Agent Skills is named alike. A library containing `managing-databases`, `analyzing-spreadsheets` and `writing-documentation` uses the verb + -ing form throughout, which also helps with citing Skills in documentation, organizing them, and keeping the library professional and cohesive. The practice behind these benefits is a consistent naming pattern, and mixing patterns in one collection should be avoided.